**Recognizing a failed web search**

When a search by the web search tool does not succeed in the beta Claude Messages API, the response reports it with a code instead of an array of results. Six codes are possible: `query_too_long`, `request_too_large`, `max_uses_exceeded`, `too_many_requests`, `invalid_tool_input` and `unavailable`. An error handler can branch on those strings by reading the `error_code` field. The object that carries the field has the type `web_search_tool_result_error`, and it appears as the `content` of a `web_search_tool_result` block.